**Our CI has a step that checks each tool's sample inputs against its JSON Schema. Anthropic validates those server-side anyway, so can I delete the step?**

Keep it. The Claude API's check on `input_examples`, the optional array of sample inputs in a tool definition, doesn't run in every case. An invalid example usually produces a 400 error, but the API sometimes skips the check, for instance when the schema contains a `pattern`. The request then goes through, and Claude sees the invalid example in its prompt.

That means a successful response is no evidence that your examples are correct. Validating each example against the tool's `input_schema` is the developer's job, and your CI step does exactly that. A `pattern` is only one of the cases where the check is skipped, so run the step on all tools.